Bakers using a production-planning tool keep restoring an old sourdough note from its history screen, and that revision lists ten times too much salt. The developer wants the bad text gone while the screen still shows who made the change and when.

The tool's agent uses Claude Managed Agents (beta), where each change to a document in a memory store is kept as a snapshot called a memory version. RedactMemoryVersion empties one snapshot. It clears four fields, `content`, `content_sha256`, `content_size_bytes` and `path`, and preserves the actor and the timestamps.

```http
POST /v1/memory_stores/{memory_store_id}/memory_versions/{version_id}/redact
x-api-key: <key>
anthropic-version: 2026-10-21
anthropic-beta: agent-memory-2026-07-22
```

Because `path` is cleared too, the history screen needs a placeholder label for that row. Redaction still works on an archived store. Sending `managed-agents-2026-04-01` together with the memory beta header returns a 400.